Out of curiosity, a developer reruns the eval for her Claude-powered support-ticket classifier without changing any code. About as many cases switch between pass and fail as her last "improvement" appeared to win.

The `/claude-api hillclimb` workflow, for tuning a Claude app against a fixed eval, calls this the variance bucket. It applies when pass/fail flips between identical-code runs are as large as the round-over-round delta, the score change from one round to the next. The lever being adjusted has reached the noise floor, so gains of that size cannot be told apart from chance.

Another content round will not resolve this. The workflow reports the best result so far and offers two ways forward. One is to raise the number of reps, the repeated runs of the eval cases. The other is to change the target that the loop is trying to improve.